**Get Agent on Google Cloud (Anthropic managed)**

On Google Cloud (Anthropic managed), Get Agent, the beta Managed Agents endpoint that retrieves an agent by ID, is called at `claude.googleapis.com`. The project and the workspace ID are both part of the URL path. Authentication uses a bearer token printed by `gcloud`.

```bash
curl https://claude.googleapis.com/v1/projects/$ANTHROPIC_GOOGLE_CLOUD_PROJECT/locations/global/workspaces/$ANTHROPIC_GOOGLE_CLOUD_WORKSPACE_ID/invoke/v1/agents/$AGENT_ID \
    -H 'anthropic-version: 2026-10-21' \
    -H 'anthropic-beta: managed-agents-2026-04-01' \
    -H "Authorization: Bearer $(gcloud auth application-default print-access-token)"
```